After a rehearsal, a conference presenter named Aiko wants the stage demo back at a blank slate, with no leftover code, half-finished tickets or old screenshots.

She is running the Long-Horizon Coding Agent Demo, Anthropic's archived AWS re:Invent 2025 repository, and one command wipes all agent state:

```bash
make reset
```

It does five things. It deletes the `agent-runtime` branch both locally and remotely, which removes all generated code. It closes every open issue labeled `agent-building`. It clears the demo's SSM parameters. It empties the S3 buckets for screenshots and previews. Finally, it invalidates the CloudFront caches so that stale content is purged.

Since the generated code goes with the branch, Aiko should be sure she no longer needs it there. To trigger a fresh build afterward, she creates a new GitHub issue and adds a reaction.